Cleared turn-scoped system messages do not leave the `messages` array. A turn-scoped system message is a `role: "system"` entry with `clear_at: "next_user_message"`, available in the Claude API as a beta under the header `mid-conversation-system-clear-at-2026-08-21`. After the API clears one, the entry is still part of the request, but the model does not see it and it costs no input tokens. An agent loop that repeats a reminder each turn therefore keeps the old copies in their positions with their text unchanged.